**Looking up the official redis.io documentation through a Claude plugin**

Live lookup of the official Redis documentation at redis.io is available through a plugin in the Claude plugin marketplace. The same plugin pairs that lookup with development best practices for Redis, on topics that include caching and vector search. The plugin that combines the two is Redis Development, whose marketplace slug is `redis-development`.